A paralegal at a regional freight company has spent twenty minutes answering questions about an unpaid invoice. She worries that she gave a vague account of earlier emails with the debtor and wants a chance to fix it before anything is filed away.

The `demand-intake` skill, part of the litigation-legal plugin in Anthropic's claude-for-legal GitHub repository, builds that check in. The skill gathers context for a demand letter and writes it to an `intake.md` file. Before saving, it instructs Claude to show the user the draft intake and to flag anything thin, using a prompt along these lines:

> Here's the intake. I notice [thin spots]. Before I save, anything to add?

The bracketed part is filled with the weak areas, such as her sparse history of prior outreach. She can add detail then, which matters because the `demand-draft` skill later reads the saved file.